Minutes from a sailing club's committee meetings are cut into short pieces so members can search them. One piece says only "The motion carried, with work to begin in spring," giving no hint that it concerns the new pontoon. The volunteer developer has been pasting a date and topic onto every piece by hand.

That pasting is manual metadata augmentation, and contextualized chunk embedding models make it unnecessary. They produce chunk-level vectors (one numerical representation per piece) that capture the context of the full document.

Anthropic offers no embedding model, so a Claude Platform project uses an outside provider. Voyage AI by MongoDB has `voyage-context-4`, optimized for general-purpose and multilingual retrieval quality, and its previous generation, `voyage-context-3`. Call either with `contextualized_embed()` instead of `embed()`. Total tokens across all inputs can't exceed 32,000 unless `enable_auto_chunking` is `true`, in which case the limit is 120,000.